# How to check an LLM gateway's certificate chain for Claude Desktop on 3P

Use these steps when sessions in the Claude tab of Claude Desktop on third-party (3P) fail with `SSL certificate verification failed (UNABLE_TO_VERIFY_LEAF_SIGNATURE)`. Certificate errors with a gateway trace back either to the TLS certificate chain behind the gateway's address or to a missing client certificate. This one concerns the chain: Claude Code couldn't find the certificate authority (CA) that issued the gateway's certificate.

1. **List the two candidate causes.** Either the gateway isn't sending its intermediate certificate, or the device doesn't trust the private CA involved.
2. **Set aside the app's connection test.** It can pass while the intermediate certificate is missing, since the app is able to fetch that certificate itself and Claude Code isn't.
3. **Pick a machine that connects to the gateway directly** and open a terminal on it.
4. **Print the certificates that the gateway sends.** Replace `llm-gateway.example.corp` with your gateway's host name in both places:

   ```bash
   openssl s_client -connect llm-gateway.example.corp:443 -servername llm-gateway.example.corp -showcerts </dev/null
   ```

5. **Look for the intermediate certificate** that issued the gateway's certificate.
6. **If it is absent, fix the server side.** Configure the gateway, or the load balancer in front of it, to send the full certificate chain. Otherwise, turn to the other candidate, a private CA that the device doesn't trust.